Lucía teaches a software engineering course, and her lab handouts were written around sessions that hold 200K tokens. Her students now use Claude Code with a Sonnet 5 deployment on Microsoft Foundry, and she wants their sessions to keep the size that the handouts describe.

On Microsoft Foundry, Fable models, Sonnet 5 and later, Haiku 5.5, and Opus 4.7 and later run in Claude Code with the 1M token context window by default. Omitting the `[1m]` suffix from the deployment name therefore does not give her students the smaller window with Sonnet 5.

The switch for this is the variable `CLAUDE_CODE_DISABLE_1M_CONTEXT`. Setting it to `1` keeps a 200K window instead of 1M:

```bash
export CLAUDE_CODE_DISABLE_1M_CONTEXT=1
```

Lucía adds that line to the lab setup next to the other Microsoft Foundry variables.